**Q: How much difference did skills make to Claude's analytics accuracy at Anthropic? Numbers, please.**

Anthropic's data team gave figures in its June 3, 2026 article "How Anthropic enables self-service data analytics with Claude." Without skills, Claude's ability to answer analytics questions accurately didn't exceed 21% on the team's evals. Adding skills brought accuracy consistently above 95% in aggregate, and regularly to around 99% in certain domains. A skill, in Claude Code, is a folder of markdown the agent reads on demand. These results come from the team's own evals with the skills that it developed for Anthropic's business analytics.